**A task description that mentions a command-line flag**

Deepika maintains her team's developer tooling and wants Claude to look into slow startup of detached sessions. Her task description has to name the `--bg` flag, and she has been rewording it as "the background option" for fear of confusing the command line.

She can write the flag directly. In Claude Code, `claude --bg` starts a background session, a full conversation that runs without a terminal attached. A prompt that mentions `--bg` or its long form `--background` is delivered exactly as typed:

```bash
claude --bg "find out why --bg sessions are slow to start on this machine"
```

This command starts one background session. The first `--bg` is the flag, and the second is ordinary text inside the prompt. The same holds later in the conversation: if Deepika sends a background session a reply consisting of `--bg`, it arrives as typed.